`organization_id` is the only path parameter of the "Get effective organization settings" endpoint in Anthropic's Compliance API, and it holds the organization's UUID as a string. The request also takes an `anthropic-version` header and an optional `x-api-key` header.

```
GET /v1/compliance/organizations/{organization_id}/settings
anthropic-version: <version>
x-api-key: <API key>
```

The organization has to belong to the organization hierarchy of the API key. An unknown organization returns 404, and so does an organization that lies outside that hierarchy.